Sealed Safety Data, in Enterprise Frontier Safeguards (EFS), sits in a customer's own bucket and holds the platform's prompts and instructions from that customer's Claude traffic, encrypted. The customer's team can't read it. Sealing doesn't hide all of the text, though: the same bucket has Transcripts (readable copies of prompts and responses) and Safety Cases, which the team can read and which show part of it.